The value of `max_content_tokens` is a positive integer that caps how much fetched text enters the agent's context in Claude Managed Agents. Of the two web tools, it applies to `web_fetch`, and it is written on that tool's `configs` entry in `agent_toolset_20260401`. The cap covers text content only; binary content such as PDFs is not limited by it.

```json
{ "type": "web_fetch", "name": "web_fetch", "enabled": true, "max_content_tokens": 50000 }
```